**Q: How should I guard against sending a badly formed payload when my app updates Zoom Phone call handling settings?**

Check the payload on your own server first. The phone skill of the Zoom Plugin, a partner-built Claude plugin in the anthropics/knowledge-work-plugins repository, advises in `call-handling-patterns.md` that you keep a server-side validator that rejects malformed call-handling payloads before the API call is made. A bad payload is then stopped before it goes to an endpoint such as `PATCH /phone/extension/{extensionId}/call_handling/settings/{settingType}`. The file gives this advice among its drift watchpoints, next to warnings that enum and action values may evolve and that routing field names differ between parts of the docs and old implementations.